A misspelled top-level setting in a Claude apps gateway policy keeps the gateway from starting, and the error names all such keys at once. An unfamiliar entry inside `env`, `pluginConfigs`, or under `permissions` is accepted instead, because those areas are left open for entries that newer Claude Code clients may understand. The difference comes from the gateway's boot-time validation of each `code` or `cli` document against the Claude Code CLI settings schema.